**curl command to revoke a Claude API key?**

Send a POST with an empty body to the Revoke API Key endpoint, which belongs to the Claude API's beta organization section:

```bash
curl https://api.anthropic.com/v1/organizations/api_keys/$API_KEY_ID/revoke \
    -X POST \
    -H 'Content-Length: 0' \
    -H 'anthropic-version: 2026-10-21' \
    -H "Authorization: Bearer $ANTHROPIC_API_KEY"
```

The two variables do different jobs. `$API_KEY_ID` is the ID of the key being revoked, while `$ANTHROPIC_API_KEY` authenticates the request as a bearer token in the `Authorization` header. `Content-Length: 0` signals that no body is sent, and the `anthropic-version` header is optional. The revocation is permanent. Should the command return a 5xx error, run it again, because the key might still work.